# Same setting, two models: Claude Sonnet 5.5 and Claude Sonnet 5.6 compared

Five settings that work on Claude Sonnet 5.5 give a different result on Claude Sonnet 5.6.

| Setting | Claude Sonnet 5.5 | Claude Sonnet 5.6 |
|---|---|---|
| No effort level set | Runs at `high` | Runs at `medium` |
| `thinking: {"type": "between_tools"}` | Turns thinking off | 400 error |
| `output-300k-2026-03-24` beta header | Raises the output limit for batch requests | No effect |
| Some MCP connector server names | Accepted | 400 error |
| Advisor tool (beta) | Accepts more advisors | 400 error if the advisor is Claude Sonnet 5.5 |

**Effort.** This row produces no error, so the drop is easy to overlook. Claude Sonnet 5.6 offers the best combination of speed and intelligence for well-scoped coding, agent, and enterprise workloads, but a request has to set `high` explicitly to stay at that level.

**Thinking.** The error is recognizable by its first sentence: `"thinking.type.between_tools" is not supported for this model.`

**Batch output.** Because the header does nothing on Claude Sonnet 5.6, the failure comes from the token limit. A request whose `max_tokens` exceeds the standard limit returns an error, so batch output has to fit within that limit.

**Server names.** `localhost:8080` is one rejected name, and its colon is the reason. Short names limited to ASCII letters, digits, hyphens, and underscores need no edits. Anything else calls for a test, followed by a rename if the API refuses it.

**Advisor.** An application that uses Claude Sonnet 5.5 as its advisor must pick a supported one, and Claude Sonnet 5.6 itself qualifies.